A 75% disinterested stockholder vote for §280G cleansing serves as the sample approval threshold in a template for pre-closing corporate actions, with IRC §280G(b)(5)(B) shown as a sample statutory citation. Both are placeholder examples: the first illustrates the `approval_threshold` field and the second illustrates `statutory_or_charter_source`. The template is the handoff schema through which diligence findings reach the closing-checklist skill in the corporate-legal plugin of Anthropic's claude-for-legal repository.